Adding `"prefix_mismatch_behavior": "drop_block"` to a token count on the Claude API is only half of the request. The option, which tells the API to drop thinking blocks that fail the prefix check (the test that content before a block is unchanged), is a beta control and has to travel with a header. If your Messages calls already use the option, copy their header over, because counting takes the same one:

```text
anthropic-beta: thinking-binding-controls-2026-08-01
```

An error that still asks for this header means the header never arrived.